**Doesn't Anthropic execute my function once I describe it in `tools`? My lookup never fires.**

It doesn't. A tool that you define this way is a client tool, meaning your code runs it. When Claude calls it, the Messages API returns `stop_reason: "tool_use"`, and each `tool_use` block in `content` carries the tool's `name` and `input`. In Python, where `execute_tool` is your own function:

```python
if response.stop_reason == "tool_use":
    for block in response.content:
        if block.type == "tool_use":
            result = execute_tool(block.name, block.input)
            # Return result to Claude for final response
```

Go through every block, run each call, and return the results to Claude so it can produce its final response. One exception applies to Resumable Messages (beta): with them enabled, the tool calls can sit in earlier responses of the turn, so follow that feature's steps instead.